# Decision guide: which Inference hooks events does your policy need?

Inference hooks are an option only for Claude Enterprise organizations. To use them, you build an AI security server: an HTTPS service that receives Anthropic's signed `POST` requests, called frames, and answers allow or deny. Choose events by the moment at which you need to decide.

**To judge a conversation before the model works on it,** handle frames whose top-level `type` is `"prompt"`. One arrives for each governed inference request, ahead of inference, carrying the transcript. If the rule differs by product, consult `source`, where `application` holds the Claude product (such as `claude-ai`) and `client` holds the kind of app (such as `web`).

**To judge actions the model wants to take,** handle `"tool_call"`. It is sent when a response includes tool calls and none has run yet. The organization needs **Validate tool calls** turned on.

**To judge a file before storage,** handle `"file"`. It applies to files that a file check covers, and it requires **Check files**.

Whichever you pick, Anthropic holds until your reply comes or the verdict timeout passes, so evaluation time matters for every event.

Two things are poor foundations for a rule. The first is the expectation of a complete set of events: an organization may get some kinds of frame and never others, and a `type` you don't recognize has to be handled gracefully. The second is the prompt frame's `metadata` field. It is a reserved extension map with string keys and string values, and Anthropic currently sends it empty. Require nothing from it, and accept frames where it is missing, present, or carrying keys you haven't seen.